A photographer's tool uses `claude-opus-5-5` to fetch proofs from print-lab websites. Reading a transcript, its developer finds her home directory path inside an error that the model received after a failed action.

The browser toolset in Anthropic's Python and TypeScript SDKs (beta) doesn't hide local paths in four places: a driver member's error text, the line an action such as `left_click` returns, a failed download's error, and a dismissed dialog's message. A `ToolError` from a URL policy, a file policy or a `confirm` callable (the approval callback) also reaches Claude as written.

The fix is in her own code. She catches exceptions inside each driver member and raises `ToolError` with text she wrote, rather than letting the browser library's message through. In TypeScript she would throw it. She leaves local paths out of that text, including in her policies and her `confirm` callable.